**`x-mcp-header` example: the `execute_sql` tool**

`x-mcp-header` tells a Model Context Protocol (MCP) Streamable HTTP client (revision 2026-07-28) to mirror a tool parameter into a header. This definition annotates `region` and leaves `query` unannotated:

```json
{
  "name": "execute_sql",
  "description": "Execute SQL on Google Cloud Spanner",
  "inputSchema": {
    "type": "object",
    "properties": {
      "region": {
        "type": "string",
        "description": "The region to execute the query in",
        "x-mcp-header": "Region"
      },
      "query": {
        "type": "string",
        "description": "The SQL query to execute"
      }
    },
    "required": ["region", "query"]
  }
}
```

Calling it with `{"region": "us-west1", "query": "SELECT * FROM users"}` produces `Mcp-Method: tools/call`, `Mcp-Name: execute_sql` and `Mcp-Param-Region: us-west1`. The `region` value remains in the body's `arguments` as well, and `query` gets no header.